**Q: We're down to two finalists. Am I right that I can just ask "Compare Vendor A vs Vendor B" with the Operations plugin's `/vendor-review` skill and get them laid out next to each other?**

That's correct. The `/vendor-review` skill in the Operations plugin of Anthropic's anthropics/knowledge-work-plugins repository gives "Compare Vendor A vs Vendor B" as a request that gets a side-by-side analysis. When vendors are being compared, the skill tells Claude to produce a side-by-side matrix across seven dimensions: pricing, features, integrations, security, support, contract terms and references. Replace Vendor A and Vendor B with the names of your two finalists. Comparison is also one of the skill's three review types, along with New and Renewal.